Resending the old turns alongside their summary is not how a condensed Claude conversation carries on. The old turns leave the history. If two user messages and two assistant messages were summarized, the next request opens with the summary and continues directly with the third user message, and none of the earlier four appear. The item in that leading position of `messages` is the signed `compaction` block from on-demand compaction, a Claude API beta whose `compact-2026-09-04` header also belongs on this follow-up request.